**Six Kinds of Source Compared: What the Enterprise Search Digest Collects**

The digest skill of Anthropic's Enterprise Search plugin draws on whichever MCP sources, or connected tools, a user has set up. Claude is instructed to identify them the same way that the plugin's search command does. The skill refers to them by six placeholders beginning with `~~`, which the plugin's CONNECTORS.md file explains. Each kind of tool gets its own gathering instructions.

| Placeholder | Activity that Claude is told to gather |
|---|---|
| `~~chat` | Messages mentioning the user (`to:me`), recent activity in the user's channels, threads the user participated in, new messages in key channels |
| `~~email` | Recent inbox messages, threads with new replies, emails with action items or questions directed at the user |
| `~~cloud storage` | Documents recently modified or shared with the user, new comments on docs the user owns or collaborates on |
| `~~project tracker` | New or updated tasks assigned to the user, tasks completed by others that the user follows, comments on tasks the user is involved with |
| `~~CRM` | Opportunity stage changes, new activities logged on accounts the user owns, updated contacts or accounts |
| `~~knowledge base` | Recently updated documents in relevant collections, new documents created in watched areas |

The rows differ in what ties an item to the user. In chat and email it is often being addressed, through a mention or a question. For cloud storage and the project tracker, the link comes from sharing, ownership, collaboration, assignment or following. The CRM instructions limit newly logged activities to accounts that the user owns, while the knowledge base instructions look at relevant collections and watched areas.